# Defaults and Per-Tool Settings in the Managed Agents Agent Toolset (Go)

The agent toolset of Claude Managed Agents (beta) is one entry in an agent's `Tools` list, and it covers several individual tools, web fetch and web search among them. In the Go SDK it is configured through `anthropic.BetaManagedAgentsAgentToolset20260401Params`, which separates settings into two levels.

**The default level.** `DefaultConfig` carries settings for the toolset as a whole. Its type is `anthropic.BetaManagedAgentsAgentToolsetDefaultConfigParams`, and `PermissionPolicy` is one of its fields. The policy is a union, a struct in which setting an `Of...` field picks the variant. The auto policy is selected with `OfAuto` and an empty parameter struct.

**The individual level.** `Configs` is a slice of `anthropic.BetaManagedAgentsAgentToolConfigParamsUnion`, in which an element addresses one tool. `OfWebFetch` targets web fetch and `OfWebSearch` targets web search. Setting `Enabled` to `anthropic.Bool(false)` switches the targeted tool off.

```go
toolset := &anthropic.BetaManagedAgentsAgentToolset20260401Params{
    DefaultConfig: anthropic.BetaManagedAgentsAgentToolsetDefaultConfigParams{
        PermissionPolicy: anthropic.BetaManagedAgentsAgentToolsetDefaultConfigParamsPermissionPolicyUnion{
            OfAuto: &anthropic.BetaManagedAgentsAutoPolicyParam{},
        },
    },
    Configs: []anthropic.BetaManagedAgentsAgentToolConfigParamsUnion{
        {OfWebFetch: &anthropic.BetaManagedAgentsWebFetchToolConfigParams{Enabled: anthropic.Bool(false)}},
        {OfWebSearch: &anthropic.BetaManagedAgentsWebSearchToolConfigParams{Enabled: anthropic.Bool(false)}},
    },
}
```

The value `toolset` is then assigned to `OfAgentToolset20260401` in a `Tools` element. This configuration matches the Go SDK's GitHub MCP (Model Context Protocol) example, which disables both web tools and still lists the agent toolset. Removing two tools therefore does not require removing the toolset.

To place a setting, ask how far it reaches. A default such as the auto permission policy belongs in `DefaultConfig`, and a switch for one named tool gets its own element in `Configs`.